**I assumed the research-agent demo's `/competitive-analysis` command only looks backward at recent news and says nothing about where a company is heading. Have I got that right?**

Not quite: it looks in both directions. The `/competitive-analysis` slash command in the research-agent demo of Anthropic's anthropics/claude-agent-sdk-demos repository ends its framework with two sections.

Recent Developments is the backward-looking one. It covers product launches in the last 12 months, partnerships and acquisitions, leadership changes, and funding rounds. The prompt attaches the "last 12 months" window to the product launches point.

Strategic Direction deals with where the company is going. It covers the publicly stated roadmap, analyst predictions, and growth trajectory.